**Upgrades from earlier releases and deleted sessions' volumes**

Some earlier releases of self-hosted Claude Managed Agents on Kubernetes keep a session's `/workspace` volume even after the session itself has been deleted. An upgrade from one of those releases deletes such volumes permanently. Before you upgrade, copy out any files you still need from the volumes that belonged to deleted sessions.